Seven weeks after taking his last study dose, a former participant phones the research nurse about numbness in his hands that might be linked to the drug. The usual window for collecting side effects has closed, and the nurse is unsure whether the call still counts.

A protocol drafted with Anthropic's clinical-trial-protocol skill (anthropics/healthcare repository) says that it does. For drugs, the skill ends routine adverse event (AE) collection 30 days after the last dose, but it adds a rule for late-onset events. An event occurring after the 30-day follow-up is reported as an AE if the participant contacts the site with an event potentially related to the intervention.

Both conditions are met here: the man contacted the site, and the numbness is potentially related. The nurse therefore reports it. The skill generates preliminary protocols only, which require professional consultation and are not medical or regulatory advice.